**Is there a "only renew if it's getting close" switch for the tunnel's `renew-cert` command?**

Yes, `--renew-before=720h`. It applies to MCP tunnels for Claude Platform (research preview) on Docker Compose with programmatic access, where the setup component handles server certificate renewal. With the flag added, the command does nothing whenever the certificate still has more than 30 days of validity left:

```bash
docker compose run --rm setup renew-cert --output=dir:/data --renew-before=720h
```

Because early runs are no-ops, the command is safe to put on a fixed schedule. Have the scheduled job run it from inside the `mcp-tunnel/` deployment directory. Keeping watch on the expiry date is still your responsibility as the operator.